**`BetaOrganizationUser` returned by Sign Out User**

`BetaOrganizationUser` is the object that the Claude API's Sign Out User endpoint (`POST /v1/organizations/users/{user_id}/sign_out`, in beta for Claude Enterprise organizations) returns with status `200` after a successful call. An example response shows `id`, `added_at`, `email`, `name`, `role` and `type`, with `type` set to `"user"`:

```json
{
  "id": "user_01WxYzAbCdEfGhJkMnPqRsTu",
  "added_at": "2024-10-30T23:58:27.427722Z",
  "email": "user@example.com",
  "name": "Jane Doe",
  "role": "admin",
  "type": "user"
}
```